**The `container` parameter**

`container` is an optional body parameter of the Claude API's beta Messages endpoint that identifies a container for reuse across requests. It accepts a string, or an object (`BetaContainerParams`) with two optional fields: `id`, the container id, and `skills`, a list of skills to load in the container. That list holds at most 20 items.

```json
{
  "container": {"id": "<container id>"}
}
```